Server-side tools are the Anthropic-provided tools on the Claude API that run entirely on Anthropic infrastructure. Using one takes a single step from the developer: declaring it in the `tools` parameter of the request. Claude handles the rest. Code execution and web search / web fetch work this way, so the developer's application does not execute those calls itself.